**Google Slides connector limitations**

The Google Slides connector lets Claude create decks and edit them in a pane beside the chat, with two current limitations. Claude can't add charts to Google Slides. In addition, edits to a Slides file may not appear live in the pane. From the file's card in the chat, "Open in Google" opens the deck in Google.